**Q: I use `claude agents` over SSH inside tmux. One row ends in `#2048` and a GitLab one ends in `!312`. What are these, and can I make them plain text?**

They link to the work each session opened. When a background session opens a pull request, Claude Code's agent view (research preview) adds a label at the right edge of its row: `#1234` for a pull request and `!1234` for a GitLab merge request. The label stays after you send the session a follow-up, while the row returns to showing live progress.

Claude Code emits the link even where it can't detect hyperlink support, and SSH and tmux are examples of that. To render the label as plain text, set `FORCE_HYPERLINK=0`:

```bash
FORCE_HYPERLINK=0 claude agents
```